**Annotated report: one replay slice, line by line**

The figures below are invented for illustration. An engineer replayed 40 captured conversations from an agent that runs on Claude Opus 5.5 and sometimes hands off to another model.

| Line | Result |
|---|---|
| Conversations with `prefix_binding_mismatch` | 12 |
| Conversations with `model_binding_mismatch` | 5 |
| Production requests affected | 0 |
| Diagnosis header on 200s via the cloud route | not seen |

**Background.** Preserved thinking validates each replayed `thinking` block against the conversation and model that produced it. The replay set `drop_block`, which discards blocks that fail.

**Line 1** comes from the prefix check and means earlier content was edited between requests. It is the only figure that measures the harness's edits, so fixes are judged against it.

**Line 2** comes from a separate model check whose entries arrive in the same response. These five conversations moved to a model that cannot read the earlier blocks. Such entries are expected, carry no charge, signal no harness defect, and have not led to a 400 in any test to date. They appear in the report because the reasoning is gone all the same. Adding them to line 1 would misstate the problem.

**Line 3** is zero because the field taking `drop_block` or `error` applies to the individual request carrying it. Only the replayed requests had it.

**Line 4** does not suggest the check was skipped. Amazon Bedrock, Claude Platform on AWS, Google Cloud and Microsoft Foundry each run it. A platform decides for itself whether to pass the diagnosis header along on a 200, and the response remains the sole place where the result shows.